# From laptop to production: what changes in the Slack × Claude Managed Agents bridge

The `managed-agents/slack` quickstart in the anthropics/claude-quickstarts GitHub repository is a webhook bridge. A Slack @mention arrives at `/slack/events` and starts a Claude Managed Agents session. When the session goes idle, Anthropic calls `/managed-agents/webhook`, and the bridge posts the reply in the Slack thread. The production notes in the quickstart's `skill.md` name three infrastructure pieces that differ between local development and production.

| Concern | Local development | Production, per `skill.md` |
|---|---|---|
| Public URL | An ngrok tunnel (`ngrok http 3000`) | A real deploy |
| Duplicate detection | In-memory `seenEventIds` Sets | Redis or a database, for multi-instance idempotency |
| Slack credentials | One static `SLACK_BOT_TOKEN` | For a distributed app, a per-team store keyed on `metadata.slack_team`, plus the Slack OAuth flow |

**Hosting.** The note on this step is short: "Replace ngrok with a real deploy. Nothing else changes."

**Idempotency.** The term means that handling a repeated delivery has no extra effect. Both senders retry: Slack resends with the same `event_id` in the body, and Anthropic resends with the same top-level `event.id`. The quickstart dedupes these with Sets held in memory, and `skill.md` says to move that record to Redis or a database when idempotency has to hold across several instances.

**Tokens.** The third row applies only to a distributed Slack app, meaning one that serves multiple workspaces. At kickoff the bridge already sets `slack_team` in the session's `metadata`, alongside `slack_channel` and `slack_thread_ts`. The per-team token store uses that value as its key in place of the single `SLACK_BOT_TOKEN`, and the app also needs the Slack OAuth flow added.